**Q: If Claude can't find my client's household in Addepar, surely it checks Orion next instead of bothering me?**

It's told not to. The portfolio-rebalance-review skill in Anthropic's Claude for Financial Advisors plugin uses an Ask-Once, Then Route Convention when two platforms could supply holdings. Whatever the first household search returns (a match, several candidates, nothing, or an unreadable error), the next move is asking you which platform is the book of record, before any other call to either one.

A name that doesn't resolve goes into that same question. The skill's example: "I couldn't find a Lindqvist household in Addepar — is Orion their book of record, or do they go by another name?" Which platform holds the household is the advisor's to say.